**`$.theme.set` and `$.theme.clear` act on one shared theme**

`$.theme.set` and `$.theme.clear()` (Claude Code v2.1.319 or later) operate on a single theme per session, not one per mod. A mod calling `$.theme.set` replaces the session's backdrop, colors, message style and sound. A mod calling `$.theme.clear()` removes those same four things, whichever mod set them. For that reason, a mod should call `$.theme.clear()` only when the user asks for it.